Devika leads a data platform team and is about to set up Anthropic's On-Call Kit. She worries that she will either have to list every kind of outage her team sees from memory, or end up stuck with categories designed for someone's build system.

Neither happens. The kit's setup skill, `oncall-setup` (a skill is a markdown instruction file telling Claude how to do one job), has a mining phase that reads her team's past incidents and discovers the team's own failure classes from that history. According to the README, the CI names in the kit's templates "are placeholders, not defaults," so they are not categories her team inherits. She starts setup in the incident channel:

```
@Claude run the oncall-setup skill
```

Each phase waits for her sign-off, and she reviews and corrects the drafted playbooks.